**A screenshot request came back and nothing happened**

An application that receives `stop_reason: "tool_use"` for a screenshot, a shell command, or a file edit still has work to do. It must run the call and send the outcome back to the Claude API in a `tool_result` block. Anthropic wrote the schema and trained Claude on it, but execution is not part of what Anthropic provides. This division applies to all the Anthropic-schema client tools: computer use, bash, text editor, browser use, and memory.